**Q: Writing a handoff note for our cloud team. What's the click path for EFS storage, and do they have work on their side?**

They do. For a platform offering Enterprise Frontier Safeguards (EFS) on Claude Platform, the Claude Console route is:

1. Open the Data retention page at platform.claude.com/data-controls/retention.
2. Make sure **Organization** is selected at the top.
3. Find **Storage destinations** and follow **Connect storage**.

Go through this together with your cloud team, because part of setting up customer-owned storage happens in your company's cloud account. Switching to the Admin API doesn't remove that part, since both routes include it. If you use a customer-managed key, you also create and register it.